An engineering manager's team has agreed to keep Claude Code sessions at the smaller context size. Reminding people not to pick the larger option in the model picker hasn't worked, and some models use the large window without anyone choosing it.

Setting `CLAUDE_CODE_DISABLE_1M_CONTEXT` to `1` turns off 1M context window support and closes both gaps. Claude Code drops the `[1m]` model variants from the model picker. Models that run with the 1M window by default are held to a 200K window.

```json
{
  "env": {
    "CLAUDE_CODE_DISABLE_1M_CONTEXT": "1"
  }
}
```

A variable under `env` in a settings file applies however `claude` is launched. The option is also useful for enterprise environments with compliance requirements.